Filesystem MCP is a Model Context Protocol (MCP) server that the claude-automation-recommender skill, in the claude-code-setup plugin of anthropics/claude-plugins-official, lists under File & Data. The skill's reference file calls it best for "Enhanced file operations beyond built-in tools". Three situations prompt the recommendation: complex file operations such as batch processing, file watching to monitor changes, and advanced search using custom patterns.